Settings that a user supplies during setup can be checked after they are gathered. An example Claude Code slash command collects them with the AskUserQuestion prompting tool and then runs three checks:

```markdown
Check if configuration is valid:
- Required dependencies available?
- Settings compatible with each other?
- No conflicts detected?
```

When a check fails, the errors are displayed and the user chooses Fix (adjust settings), Override (proceed despite warnings) or Cancel (abort setup), which leads to a retry, a continuation or an exit. With `allowed-tools: AskUserQuestion, Bash` in its frontmatter, this is the Validation Loop pattern from `interactive-commands.md` in plugin-dev's command-development skill (anthropics/claude-plugins-official).